**My dashboard labels a Claude API call "default workspace" whenever the workspace header is missing. Nothing ever gets that label. Why?**

The check rests on a wrong assumption. The Claude API includes the `anthropic-workspace-id` response header for the organization's default workspace too, so its absence is not the signal you're looking for. A call whose credential resolves to the default workspace returns an ID just as any other does:

```
anthropic-workspace-id: wrkspc_01AbCdEfGhJkLmNpQrStUvWx
```

That value is only an example of the format. The header holds the ID of whichever workspace the request's credential resolved to. Change the dashboard to group by the header's value, and apply the "default" label to the ID of your own default workspace.